**Why a row turned grey**

Pressing `Ctrl+X` on a Claude Code background session, or running `claude stop`, leaves its icon grey. You can see the same grey icon without having done either: it also appears when the session's process was terminated from outside Claude Code, and when the session ended during a time the background service was not running. In agent view, Claude Code's research-preview session list opened with `claude agents`, that grey icon denotes the Stopped state.